An assistant professor is drafting a grant proposal around a hypothesis she believes is original. Her fear is that a group in some neighboring discipline tested it years ago under different terminology.

Owl is the FutureHouse agent for this check. Previously called "Has Anyone," it focuses on novelty assessment, which means determining whether a research idea has precedent. FutureHouse's Skarlinski explained in Anthropic's case study: "Owl emphasizes recall, searching across fields to determine if your hypothesis is truly novel." The cross-field search is the part that addresses the professor's worry about other disciplines. The case study says Owl helps researchers avoid duplicating existing work while identifying innovative approaches. It is one of four FutureHouse agents, alongside Crow, Falcon and Phoenix, with Claude powering their reasoning.